Matching agent and environment IDs cannot tell a bridge that a Claude Managed Agents session is its own. Agent IDs are not secret, so checking `session.agent.id` and `session.environment_id` only screens out unrelated sessions. A person with credentials for the shared Anthropic workspace could launch the very same agent, set `linear_session_id` and `linear_org_id` to any target, and have a trusting handler publish their words in a Linear issue with the bridge's token. The skill.md of the Linear bridge quickstart in anthropics/claude-quickstarts (`managed-agents/linear`) therefore treats session `metadata` as a reply address, never as proof of ownership.